**Why were people signed out right after I set a session cap?**

*I just added a Maximum session length in Claude for Government and assumed the clock would start from when I saved it. Instead, several members were prompted to sign in again. Is this a bug?*

That's the intended behavior. **Maximum session length**, the longest a member can stay signed in even while active, is always measured from the member's original sign-in, not from when you saved the value. A session that is already older than your new maximum ends as soon as it picks up the change, and the member is asked to sign in again.

What that sign-in looks like is up to your identity provider. It may ask the member to authenticate again, or it may pass them straight through.